In Anthropic's corporate-legal plugin, part of the claude-for-legal repository on GitHub, diligence findings first accumulate through the diligence-issue-extraction skill. Later, when a "decision needed" item turns into a condition for closing the deal, it goes to the closing-checklist skill. Between those two steps is the skill that reads the extracted findings, briefs the deal team and passes such items along, and its name is deal-team-summary.